When a product health indicator (an L1 metric) changes, finer measures are needed to investigate it. The metrics-review skill in Anthropic's knowledge-work-plugins GitHub repository points to conversion at each funnel step, usage and adoption per feature, breakdowns by plan, company size, geography or user role, performance figures such as page load time, error rate and API latency, and engagement with specific content. It calls these detailed measures L2, or diagnostic, metrics.